Wei maintains an open-source parser and often works from a borrowed laptop, so he runs Claude Code in cloud sessions. One skill enabled on his claude.ai account has a line in its instructions that starts with an exclamation mark and holds a shell command. He had been pasting that command's output by hand, assuming a downloaded skill couldn't run anything.

In a cloud session, the `!` commands in the body of a skill synced from claude.ai can run. They go through Claude Code's usual permission checks, so Wei can drop the manual pasting, but he should expect those checks to apply.

How Claude Code treats a synced skill's body depends on where the session runs. In a Cowork session on the desktop, for instance, each `!` command line in that same skill is replaced with a placeholder.